**Deletion: the only Plugins API control that withholds a member-owned plugin**

`DELETE /v1/organizations/plugins/{plugin_id}` is the one way the Claude Enterprise Plugins API can keep a member-owned plugin from being used. It works only when the plugin's marketplace is `manual`, and it is permanent. The reversible route of setting installation settings to `not_available` exists for organization-owned plugins and does not extend to plugins that members own.